Getting an iPhone Duo on screen in Claude Code Desktop can be as simple as naming it. A request such as "Run the app on the iPhone Duo simulator and check the settings screen closed, half open, and open." opens that device in the iOS Simulator pane and asks Claude to check one screen in every pose. Switching the pane to the device by hand works too. If no iPhone Duo appears among the listed devices, pick an iPhone Duo device type through **Add simulator…**, the last entry in that list. The pane is a macOS public beta, and this device requires Xcode 27.1 and Claude Desktop v4.29.0 or newer versions.